**sObject Collections in the Salesforce REST API**

Collections are the `/composite/sobjects` endpoints, which handle up to 200 records in one call, of the same or mixed `attributes.type`. `POST` creates records, and `PATCH` updates them, with each record needing an `Id`. The `allOrNone` option is a body field for `POST` and `PATCH` but a query parameter for `DELETE`. The API reference in the `salesforce-api` skill of Anthropic's claude-tag-plugins repository also lists a batch read and an upsert:

```
POST / PATCH / DELETE /composite/sobjects
GET   /composite/sobjects/{type}              params: ids, fields (comma-separated)
PATCH /composite/sobjects/{type}/{extField}   upsert by external ID, up to 200 records
```